Because the app resolves a proxy for the inference endpoint and hands that one proxy to the Claude Code engine known as the agent, other traffic depends on the same result. If that proxy does not carry web fetches or MCP connections, they fail. They can also fail when the result was `DIRECT` and no proxy was handed over. Either way, the symptom in Claude Desktop on 3P is a Code session where inference succeeds while fetches or MCP connections break.